A bakery owner runs a small business and keeps the books on the same online platform that her outside accountant uses. She has started using Claude for everyday questions and wonders whether it can connect to that system, or whether she has to copy numbers across by hand.

Her platform is Pennylane, an accounting and financial management platform used by SMEs (small and medium-sized enterprises) and by their accounting firms. Pennylane has a connector for Claude, listed in the claude.com marketplace. A connector here is the link that gives Claude access to data held in Pennylane, and this one is read-only. To set it up, she opens the Pennylane listing at claude.com/marketplace/plugins/pennylane-mcp and selects "Add to Claude". Because access requires a paid Pennylane plan, Essentiel or above, she should check her subscription first.